After an afternoon of building, a nonprofit grants officer asks how she can trust that her plugin is put together correctly before she installs it.

Phase 5, Review & Package, of the create-cowork-plugin skill in Anthropic's knowledge-work-plugins repository puts a check ahead of packaging. Claude lists each component it created with its purpose, asks whether she wants adjustments, and then checks the plugin structure with this command:

```bash
claude plugin validate <path-to-plugin-json>
```

The command may be unavailable, for example when running inside Cowork. In that case Claude verifies the structure manually and reports what passed and what didn't, the same way the CLI validator would. Any errors are fixed before Claude goes on to package the `.plugin` file.